An intern assembling a research report assumes someone will pick only the best few charts and leave the rest out. The initiating-coverage skill in Anthropic's financial-services repository plans otherwise. The `chart_index.txt` file written in Task 4 (Chart Generation) ends with a note that Task 5 will embed all charts created, 25 to 35 of them, throughout the report. The stated reason is visual density, at one chart every 200–300 words. These are the lines that write the closing note:

```python
f.write("NOTE: Task 5 will embed ALL charts created (25-35) throughout\n")
f.write("the report for visual density (1 chart every 200-300 words).\n")
```

Any optional chart made in Task 4 is therefore meant to appear in the report as well.